An employee working from home Wi-Fi, from a phone on mobile data, or from a laptop that has dropped off the VPN may find a Claude Enterprise organization unreachable while a personal account and other organizations still open after sign-in. Connecting through one of the organization's listed networks ends the block. This is the expected behavior of the Enterprise IP allowlist, a beta feature that admits only specific IP ranges.